# Troubleshooting: List Code Artifacts (Claude Compliance API)

Start any diagnosis from the simplest call, a GET to `https://api.anthropic.com/v1/compliance/apps/code/artifacts` that carries neither query parameters nor a body. It separates filter mistakes from everything else:

```bash
curl https://api.anthropic.com/v1/compliance/apps/code/artifacts \
    -H 'anthropic-version: 2026-10-21' \
    -H "Authorization: Bearer $ANTHROPIC_COMPLIANCE_API_KEY"
```

**Symptom: fewer Artifacts arrive than expected.** One response is one page, with at most 20 results unless `limit` is raised (the maximum is 100). When the reply shows `has_more: true` and a `next_page` token like `cGFnZV90b2tlbl9leGFtcGxlXzE3MzQ1Njc4OTA=`, more requests are needed. Send the token, unparsed, as the `page` query parameter, and repeat until `next_page` is absent. A `has_more` of true can precede an empty page, which is not a reason to stop.

**Symptom: the owner's email address is missing.** The address lives in the `user` object, which holds `id` and `email_address`. That object is null when an agent session published the Artifact, when the owner's account has been deleted, or when the owner no longer belongs to an organization the key may read. Fall back on `owner_user_id`, a tagged ID with the `user_` prefix such as `user_01WxYzAbCdEfGhJkMnPqRsTu`. When set, it survives account deletion or the owner leaving every organization under the parent. It is null for Artifacts published by an agent session.

**Symptom: a date parser rejects the timestamps.** In Anthropic's example response, `updated_at` and each version's `created_at` look like `2025-03-14T09:05:17.456789Z`. The trailing `Z` denotes UTC and the fraction runs to microseconds, so a pattern that stops at whole seconds does not fit. Either field can also be null.